Partway through chats with a houseplant-care app, cache reads for the conversation history drop away. The logs show three triggers: a user uploads the first photo, the code forces a diagnosis tool, or the code restricts Claude from calling tools in parallel.

All three are known invalidators in Claude API prompt caching, whose prefix runs `tools` → `system` → `messages`. Each of these changes invalidates the messages cache:

- changing `tool_choice`
- changing `disable_parallel_tool_use`
- toggling between images present and images absent

The developer can hold `disable_parallel_tool_use` steady for a whole conversation. If `tool_choice` has to vary mid-conversation, it is worth considering cache breakpoints, the `cache_control` markers that end a cached prefix, placed before the point where the variation happens.